**Checking where a web-informed answer came from**

A user who wants to verify a claim drawn from the internet needs to know where it originated. Anthropic addressed this with direct citations, writing in its March 20, 2025 announcement that they are provided "so you can easily fact check sources." The citations appear when web information has been worked into a response. They are part of Claude's web search feature, which at launch ran in conversations with Claude 3.7 Sonnet.